**What's actually sitting in our Claude file storage? I'd like a printout with sizes, in as little Python as possible.**

A two-line loop over the Files API listing produces it:

```python
import anthropic

client = anthropic.Anthropic()

for f in client.files.list():
    print(f"{f.id}: {f.filename} ({f.size_bytes} bytes)")
```

Each line shows a file's ID, its name and its size in bytes. There is no paging code to write, because the Anthropic Python SDK auto-paginates when you iterate the list result directly. Don't add `.data`, which limits you to the first page.

The sizes are useful next to the limits: 500 MB per file and 1 TB in total per organization. This code needs SDK 0.124.0 or later and no beta header, and the Files API is unavailable on Amazon Bedrock and Google Vertex AI.